Staff at an architecture practice keep calling Marta's help desk about a prompt in Claude Desktop asking them to approve settings sent by the firm's own configuration server. She wants the prompt gone.

In Claude Desktop on third-party (3P) deployments, that server is a bootstrap server, and the consent prompt covers what it delivers, such as sign-in addresses, inference endpoints, helper scripts and connectors. The boolean key `trustBootstrapDelivery` ("Trust bootstrap-delivered settings", since version 1.26832.0) skips the prompt, so Marta sets it to `true` in an MDM profile or the local configuration file.

The unset behavior depends on where the server address came from. With the key unset, the prompt is skipped only if machine-wide device management set the bootstrap URL. Where a machine-wide profile does set `bootstrapUrl`, users are asked only if `trustBootstrapDelivery` is `false`, which is the way to keep the prompt on such devices.